An agency's senior motion designer has a question before a junior colleague starts asking an AI for first drafts. If the draft is almost right, can she open it and fix the details by hand, or will she be stuck with what comes back?

For the Jitter connector, the listing in the Claude marketplace answers this directly: “Everything Claude creates is a fully editable Jitter file.” Jitter is a motion design platform, and the connector brings Claude into a user's Jitter files. According to the listing, the user opens what Claude made in Jitter to refine, preview and export it. So the colleague prompts Claude for a draft, and the senior designer opens that file in Jitter, polishes it in the timeline, previews the animation and exports the finished content.